**Tracing One File Through Its Versions**

Consider a single document, `/formatting_standards.md`, kept in a Claude Managed Agents memory store. Memory stores are a public beta feature (header `agent-memory-2026-07-22`) that preserves text documents across agent sessions.

Three objects are involved in the life of this file. The store has a `memstore_...` ID and is scoped to the workspace. The file is a memory, with a `mem_...` ID scoped to that store. Its history consists of memory versions, each with a `memver_...` ID scoped to that memory.

A memory is exactly one text file, addressed by its `path`, and it can hold at most 100KB. Many small files are preferred to a few large ones, so formatting rules get their own path instead of being appended to one growing notes file.

Now follow three events:

| Event | Version produced | `operation` |
| --- | --- | --- |
| The file is first written | First `memver_...` | `created` |
| The agent changes the date rule | Second `memver_...` | `modified` |
| The file is removed | Third `memver_...` | `deleted` |

Every mutation adds a snapshot, removal included, and the snapshots are immutable. That record gives you an audit trail of changes, along with rollback and redaction at a chosen point in time.

The version history also explains how to handle a mistake. Secrets must never be written to memory, but imagine that the second event had pasted a token into the file. The required cleanup is to delete the memory and also redact the affected versions.